`strict: true` tools are one piece of the replacement for forced `tool_choice` on Claude Mythos 5.2. Combine them with `tool_choice` set to `auto` and an explicit instruction to call the tool. JSON outputs are the alternative. One exception applies: in an organization with customer-managed encryption keys, Claude Mythos 5.2 offers neither strict tool use nor JSON outputs. Such an organization keeps `auto` and the instruction, and its own code validates the tool input.